A Claude API user profile can be active in the Cyber Verification Program while every tier reads `inactive`. This happens when the profile has only the program's access to earlier models, which does not count as a tier; a response that reports no tiers pairs the `active` value with an empty `tiers` map, `{}`. Having one or more `active` tiers is the other route to the same value. The field that combines both cases is `programs.cyber.status`, returned when the request carries no user-profiles beta header.